**When several approaches are valid**

Some tasks can be done well in more than one way and don't break when the method varies. Code review is one of them. A review skill written for Agent Skills can name its targets, such as SQL injection in database queries, authentication checks on every endpoint, race conditions in concurrent code paths, and error messages that leak internal details, and still omit exact steps. Under those two conditions, valid alternatives and tolerance for variation, the recommended approach is to give the agent freedom.